**`on('telemetry.log', …)` in a mod test**

```ts
on('telemetry.log', ($, e) => ({ value: undefined }))
```

This hook, registered in a test of a Claude Code mod (a plugin whose behaviour lives in a hooks module), answers calls to the `$.telemetry` noun of another mod. It works the way a test answers the engine's own calls, and it runs above the method of the provider, the inline plugin that adds the noun. Its `e` is typed by the engine's event, because `claude-code.d.ts` declares one for `telemetry.log`. Where that file declares no event, `e` is typed by the noun contract, the owning mod's `types/index.d.ts`.